**Q: Once the tax skill finishes my estimate or my 1099 list, can it go ahead and file for me?**

No. The tax-season-organizer skill in Anthropic's small-business plugin tells Claude not to file anything. Its output is prep material for an accountant, and filing is out of scope. The skill also makes that role visible on the page: every deliverable opens with the line "Prepared for review by your accountant — not tax advice." That sentence must appear in the document header itself, not only in the chat.